A finance chief at a family-owned U.S. distributor is looking for an adviser to help bring Claude into the business. He assumes the biggest firms serve only listed corporations and wants to know whether any of them work with private companies like his.

Deloitte's entry in the Claude Service partners directory speaks to that. Deloitte is listed in the Global Premier tier, one of three tiers along with Preferred and Select. It says it provides audit, consulting, tax and advisory services to many well-known brands, and it gives two figures for its clients: nearly 90% of the Fortune 500 and more than 8,500 U.S.-based private companies.

The second figure shows that, by Deloitte's own count, privately held U.S. businesses are among its clients. He can find the entry at claude.com/marketplace/service-partners and follow its link.